**Rows in the `data` array of the Claude for Government Analytics API**

`data` is the array of rows in an Analytics API (beta) response. Each row covers one period and one combination of the fields the request groups by. The array has no row for a day, hour, member, product, or model that had no usage. A missing row counts as zero when its period ends at or before `data_refreshed_at`, the response field that gives the time the figures run up to.